**Where did Nicole Judson at Miro get the idea to try Claude Cowork?**

From LinkedIn. Judson, Miro's Influencer Marketing Manager, told Anthropic that she saw a post from a creator marketing leader who was using Claude Cowork to take a first pass on influencer scripts against a brief. She said "it clicked immediately." At the time she was managing nearly 90 influencers across three Miro events and spending a great deal of time on small corrections, such as product capitalization and event naming. She went on to build her own tool in Claude Cowork, the Influencer Content Reviewer.